For a 3D-printing shop's failed-print explainer, written in Python, the developer wants one process with no helper writing tokens to a file. A SPIRE Agent already runs on the host.

The Anthropic Python SDK supports this in Workload Identity Federation through a token provider: a function that fetches the JWT-SVID, SPIRE's signed identity token, using py-spiffe.

```python
import os
import anthropic
from anthropic import WorkloadIdentityCredentials
from spiffe import JwtSource

AUDIENCE = "https://api.anthropic.com"
jwt_source = JwtSource()


def fetch_jwt_svid() -> str:
    return jwt_source.fetch_svid(audience={AUDIENCE}).token


client = anthropic.Anthropic(
    credentials=WorkloadIdentityCredentials(
        identity_token_provider=fetch_jwt_svid,
        federation_rule_id=os.environ["ANTHROPIC_FEDERATION_RULE_ID"],
        organization_id=os.environ["ANTHROPIC_ORGANIZATION_ID"],
        service_account_id=os.environ["ANTHROPIC_SERVICE_ACCOUNT_ID"],
        workspace_id=os.environ.get("ANTHROPIC_WORKSPACE_ID"),
    ),
)
```

`JwtSource()` connects to the SPIRE Agent socket at `SPIFFE_ENDPOINT_SOCKET`. The braces around `AUDIENCE` matter, because `audience` is a set of strings. The function itself, uncalled, is passed as `identity_token_provider`, and the SDK invokes it before each token exchange, so the workload always presents an unexpired SVID to the Claude API's exchange endpoint.